**`./agents/setup.sh` in the road trip planner**

`./agents/setup.sh` provisions the road trip planner quickstart in anthropics/claude-quickstarts. It requires ant 2.0 or later and `jq`, and it runs:

```
ant apply --yes agents environments vaults
```

That command creates the environment, vault, reviewer and planner from those directories and records their IDs in `claude-lock.json`, which `src/lib/resources.ts` reads. Afterward the script adds the two vendor keys to the vault as credentials, skipping any that the vault already holds.